The private equity plugin is an Anthropic-developed finance plugin for Cowork, built for deal sourcing and diligence. Anthropic says that with it Claude can review large document sets, extract standardized financial data, model scenarios and score opportunities against investment criteria. It is one of five finance plugins that Anthropic placed in its public finance plugin repository.